A `CompleteResultResponse`, the server's successful answer to a `completion/complete` request in the Model Context Protocol (MCP) version 2026-07-28, is shown below. Its `id` is `"completion-example"` and its `resultType` is `"complete"`. The `completion` object lists `"flask"` in `values`, gives `total` as 1 for the number of options available, and sets `hasMore` to `false`.

```json
{
  "jsonrpc": "2.0",
  "id": "completion-example",
  "result": {
    "resultType": "complete",
    "completion": {
      "values": ["flask"],
      "total": 1,
      "hasMore": false
    }
  }
}
```